**`agent_toolset_20260401`**

`agent_toolset_20260401` is a toolset for Claude Managed Agents, Anthropic's hosted runtime for stateful, tool-using agents. It provides eight tools: `bash`, `read`, `write`, `edit`, `glob`, `grep`, `web_fetch`, and `web_search`. An agent receives the set through one entry in the `tools` list passed to `client.beta.agents.create` in Python, and that entry carries this type:

```python
"type": "agent_toolset_20260401",
```